Reviewing a pull request, team lead Olu notices that three scripts create agents in three ways. One never says which identity the agent runs as, one sends null for it, and one spells out a service account. He wonders whether the agents will differ.

They will not differ on this point. In Create Agent (`POST /v1/agents`), the beta Managed Agents endpoint of the Claude API, the optional `execution_identity` parameter sets the execution principal, meaning the identity used for runs of the agent. Omitting it, sending null, or sending `{"type": "service_account"}` all store the default, which is the Anthropic-managed service account and carries no identifier.

Olu asks for the explicit form so that readers can see the choice:

```json
{
  "name": "faq-agent",
  "model": "claude-sonnet-5-6",
  "execution_identity": {"type": "service_account"}
}
```

Each request still needs `managed-agents-2026-04-01` in the `anthropic-beta` header.